`silent-failure-hunter` is the error handling agent in Anthropic's PR Review Toolkit plugin. It looks for silent failures in catch blocks, inadequate error handling, inappropriate fallback behavior and missing error logging, and it flags the severity of the error handling issues it finds. The plugin's README suggests using it after implementing error handling, when reviewing try/catch blocks, and before finalizing pull requests that include error handling. One example trigger is "Check for silent failures".